Matching a virtual camera's frame rate to the network is one of the key patterns in the Zoom plugin's Windows Meeting SDK guide (anthropics/knowledge-work-plugins). The advice is to follow what the SDK itself proposes. Its proposal is a `VideoSourceCapability` value: `width` and `height` carry the resolution, and `frame` carries the frame rate. The video source receives that value as the second parameter of the `onPropertyChange` callback.

```cpp
// inside onPropertyChange, where suggest is a VideoSourceCapability
target_fps_ = suggest.frame;
```